Twelve tools with the `canvas_` prefix appear in one Claude marketplace listing: `canvas_create`, `canvas_read`, `canvas_update`, `canvas_delete`, `canvas_list`, `canvas_search`, `canvas_edit`, `canvas_edit_image`, `canvas_apply_markup`, `canvas_import_pages`, `canvas_screenshot`, and `canvas_share`. The prefix matches the design canvas that the listing says Claude gains for presentations, sales collateral, and marketing assets. These canvas tools belong to the plugin Moda - Slides and Designs.